Lucía, a game developer, linked her desktop machine to a session running in the cloud. Since then, the session keeps greeting her with `Sign in again to load this session`. She asked her admin, who confirmed that **Require trusted devices** is switched off.

A Claude Code cloud session can ask for sign-in again after a computer has been connected to it, even when the **Require trusted devices** setting is off. The way to stop the prompts is to move the work to a new cloud session:

1. If the session can push to a repository, sign in and ask Claude to commit and push the work.
2. Start a new cloud session from the pushed branch, this time without connecting the computer.

Lucía follows both steps and continues from her pushed branch.